A biology teacher named Oskar was putting together handouts for a unit on ecosystems. He wanted small pictures beside each heading, a larger drawing for the cover, and a few friendly faces to mark the quiz questions. Some images had to be PNG files and others SVG, and he wondered whether one tool could supply all of these kinds.

The Streamline Icons plugin, made by Streamline and listed in the Claude marketplace on claude.com, covers that range. According to its listing, it inserts icons, illustrations, elements and emojis from Streamline, and the listing names two image formats, PNG and SVG. For Oskar's handouts, the icons suit the headings, an illustration suits the cover, and the emojis suit the quiz markers, all drawn from Streamline's assets through one plugin.